**Converting existing `messages.create()` calls into a batch**

*We have working Messages API calls in TypeScript and want to submit them together. How much rewriting does that take with the Anthropic SDK?*

Very little. Each call's arguments move unchanged into a `params` object, and you add a `custom_id` identifier beside it. The array of these objects goes to `client.messages.batches.create()` as one Message Batch:

```typescript
const batch = await client.messages.batches.create({
  requests: [
    {
      custom_id: "my-first-request",
      params: {
        model: "claude-opus-5-6",
        max_tokens: 1024,
        messages: [{ role: "user", content: "Hello, world" }]
      }
    },
    {
      custom_id: "my-second-request",
      params: {
        model: "claude-opus-5-6",
        max_tokens: 1024,
        messages: [{ role: "user", content: "Hi again, friend" }]
      }
    }
  ]
});
```

`params` accepts the exact same fields as a standard Messages API request.